Noor's university IT department runs an outbound proxy that rejects any connection without a credential header. She was about to write a small relay to inject that header for the hosts that run the department's Claude Code cloud tasks.

She doesn't need the relay. In a Claude Code self-hosted environment (public beta, Team and Enterprise plans, off by default), the runner, the program that executes sessions, can add a `Proxy-Authorization` header to each connection it opens to a corporate egress proxy.

One restriction affects her design. The runner's `--proxy-authorization-command` and `--proxy-authorization-file` flags can't be combined with its `--agent-proxy-url` flag. That flag concerns the self-hosted Agent Proxy, a separate proxy that adds saved credentials to sessions' requests; it is in public beta and needs Claude Tag. On any one runner, Noor uses either a proxy authorization flag or `--agent-proxy-url`.